**Serving skills to Claude Code from your own MCP server**

Developers who want their MCP server to hand skills to Claude Code, and not only tools, need a defined way for the server to list those skills and deliver them. MCP specifies that in an extension, and the server has to implement it. On the client side, users must run Claude Code v2.1.331 or newer, with v2.1.347 as the minimum when the skills arrive through a claude.ai connector. The piece to implement is the Skills extension, described at `https://modelcontextprotocol.io/extensions/skills/overview`.